# Letting Claude call code that the developer runs

An application can let Claude request a function, such as a stock price lookup, that the application executes itself. Claude signals the request with a `tool_use` block containing the input, the application runs the function, and sending the outcome back in a `tool_result` block is optional. This pattern describes client tools. Server tools, including the web search tool, are the other type, and each behaves in its own way. The Claude API takes tool definitions in the `tools` parameter.

```json
[
  {
    "type": "tool_result",
    "tool_use_id": "toolu_01D7FLrfh4GYq7yT1ULFeyMV",
    "content": "259.75 USD"
  }
]
```